**My team is excited about multi-agent setups. Does Anthropic give any kind of checklist for deciding whether we actually need one?**

Yes. Anthropic's article "Building multi-agent systems: When and how to use them" (January 23, 2026) ends with one. A multi-agent system runs several LLM instances in separate conversation contexts, coordinated through code, and Anthropic concludes that such systems are "powerful, but not universally appropriate." Before taking on the complexity of coordinated agents, it asks teams to confirm three things. First, genuine constraints exist that multiple agents would solve. Second, the decomposition, meaning the way work is divided among agents, follows context. Third, there are clear verification points where subagents can validate work. All three are meant to be confirmed before the extra agents are added.